**Did a failed EFS attach change anything?**

After an Admin API attach fails, you'll want to know whether the workspace was altered. For Enterprise Frontier Safeguards (EFS) customer-owned storage, the beta feature that keeps Sealed Safety Data in your own bucket, read the error's `message` for a list of saved changes. With no such list, nothing was changed, provided the failure carries one of the documented attach error codes, such as `transcripts_storage_required` or `storage_profile_mismatch`. The code that identifies the failure is found in `error.details.error_code`.